**Q: I started hooking up my medical records to Claude and it wants a selfie and my ID. Does that mean Claude ends up with my face and my ID details?**

No. The HealthEx connector, which links Claude to your health records, relies on a service called CLEAR to confirm who you are, and HealthEx doesn't pass your biometric data or ID information on to Claude. The check exists so that only you get access to your own health data. You can't skip it: HealthEx retrieves no clinical records until you have completed CLEAR-powered identity verification and given explicit consent. That consent is revocable, so you can take it back later.